**Q: I thought Claude Code self-hosted runners skip any repo they can't reach and carry on. Why did my session fail to start?**

Skipping is narrower than that. On a runner with no `checkout` hook, it covers certain access refusals for a repository the session only reads from, such as not found, missing credentials, failed authentication, or `access denied by the git proxy`. The session start still fails in these cases:

- a network failure
- a timeout
- any other HTTP `403`
- a refusal for a repository the session pushes results to
- a skip that would leave the session with no repository at all

Self-hosted environments run Claude Code cloud sessions on runners in your network and are in public beta on Team and Enterprise plans.